**Four Claude Tag features that deepen Claude's understanding of a team**

Claude Tag has four features that each teach Claude something different about a team's work. Connections show Claude which tools the team uses and what information is at hand. Corrections, kept through memory and channel instructions, teach it how the team thinks. Untagged replies teach it when to act on its own initiative. Routines teach it when to start work without being asked.